Seeing organizations that can't be linked during Linked billing approval (Claude API, beta) is expected for a person who belongs to several Claude Platform organizations: the chooser can show up even when only one of them can link, and it lists the others too. By contrast, a person with a single Claude Platform organization plus an organization that has only a Claude subscription gets no chooser, since the subscription-only one doesn't count. The screen in question is titled **Select an organization**.